Aiko is building a support-ticket triage service on the Agent SDK. She has defined two workers of her own, a classifier and a summarizer, and wants those to be the only agents Claude can delegate to.

Claude Code comes with built-in subagent types such as Explore, Plan, and general-purpose. In the Agent SDK and in Claude Code's non-interactive mode, one environment variable removes all of them so that you supply only your own:

```text
CLAUDE_AGENT_SDK_DISABLE_BUILTIN_AGENTS=1
```

With that set, Aiko's classifier and summarizer are the subagents she supplies in their place. One side effect matters: `general-purpose` is among the built-in types removed, and an Agent tool call that omits `subagent_type` fails with `subagent_type is required` when the session has no `general-purpose` subagent to fall back on.